Expiry in the Claude Files API, which the Claude Java SDK sets with `expiresInSeconds` at upload, makes any message that references the expired file fail. That effect should not be read as proof that the file is gone, because expiry isn't a guaranteed-deletion control. Before relying on it for data handling, read File expiration in `https://platform.claude.com/docs/en/build-with-claude/files.md`. The Files API is out of beta, and calling `client.files()` with no beta header needs SDK 2.56.0 or later.